**MCP tool descriptions**

An MCP tool's description is what Claude reads to learn about the tool. In Claude Code, Claude goes through the description of each tool on a connected MCP server and calls a tool when the task at hand needs it. Consider a meeting room server with two tools: `find_available_rooms`, which lists the rooms available at a given time, and `book_room`, which books a room. A person asks for a booking, and Claude is the one that decides to call these tools.